An identity engineer at a manufacturer wants automatic sign-in to be the norm for the engineering team's outside tools in Claude, including tools the company hasn't added yet. One tool is the exception, where people should keep using their own accounts.

On a Claude Enterprise plan, she opens the team's custom role under Organization settings > Roles and selects the Connectors tab. In the All connectors row she chooses Managed authorization (beta), which connects members through the organization's identity provider without their signing in. A choice of Managed authorization or Individually in that row sets the connection method for every connector at once, and any connector added later inherits it. That becomes the role's default. She then overrides the one exception by setting that connector to Individually, the method in which each member signs in with their own account.